Hana's history viewer for a writing assistant crashed on one old entry. The request had succeeded, but the file path and the size came back empty. She had assumed that a scrubbed entry would produce an error that she could catch.

With the beta Retrieve a Memory Version endpoint of the Claude API on Amazon Bedrock, fetching a redacted memory version (one entry in a memory's change history) succeeds. Four fields are set to `null` in that case: `content`, `path`, `content_size_bytes`, and `content_sha256`.

The field that shows whether a version was redacted is `redacted_at`, so her viewer should check it first. A null `content` alone does not settle the question. Anthropic's example response has both of these values together:

```json
{ "content": null, "redacted_at": null }
```

Hana's code also has to tolerate `null` in all four fields.